**I tend to ramble instead of picking items off a list. If Claude gives me fifteen numbered ideas under the doc-coauthoring skill and I just say "I like most of it but...", what happens?**

The workflow continues. Anthropic's doc-coauthoring skill, in the anthropics/skills repository, anticipates freeform feedback during Curation, the step where you decide which brainstormed points go into a section. If you reply with something like "looks good" or "I like most of it but..." instead of numbered selections such as "Keep 1,4,7,9", the skill tells Claude to extract your preferences and proceed. Claude is to parse what you want kept, removed or changed and apply it. Gap Check follows, where Claude asks whether anything important is missing from the section.